**Q: In my error handler, how do I tell "this agent is paused" apart from any other bad request? Client of a self-hosted Claude Managed Agents server.**

Look past the HTTP status at the error code. A paused agent produces a `400` whose `error.details.error_code` equals `agent_paused`. Three kinds of request get it during the pause: creating a new session, sending a message, and sending a tool confirmation.

Tool results are the exception. The server keeps accepting them while the agent is paused, unless the same request also contains an interrupt. A successful tool-result call therefore says nothing about whether the agent is available. The refusals last until the agent is unpaused, and they also reach new sessions of any coordinator that lists the paused agent as a subagent.